`k12-lesson-differentiation`, the skill in Anthropic's k12-teacher-skills repository that adapts a lesson into proficiency tiers, includes a fallback for Social Studies lessons when the Learning Commons Knowledge Graph (KG) is not connected. In that case it tells Claude to proceed from best knowledge and to add this footer to the teacher plan: "Generated without the Learning Commons KG. Standard text, prerequisite grounding, and misconceptions reflect general best practice." The fallback applies only without the connector; when the graph is connected, the skill treats skipping it as a critical failure.